**Shortest way to create a `BetaManagedAgentsTextBlock` in C#?**

*Just moved the `Anthropic` package to 13.0.0. Do I still need the whole initializer with `Type` and `Text`?*

No, and the `Type = BetaManagedAgentsTextBlockType.Text` line has to go. In the Claude C# SDK v13 (API version `2026-10-21`), a `required` property that can hold only one value is a `JsonElement` that the constructor fills in, the same as `TextBlockParam.Type` in earlier versions. That leaves `Text` as the only required property here, and a class with one required property left gains a constructor that takes it. Either line works:

```csharp
new BetaManagedAgentsTextBlock { Text = "Hello Claude!" };
new BetaManagedAgentsTextBlock("Hello Claude!");
```

The second is the shortest.